**Tool permissions and missing write tools (personal Microsoft account)**

Tool permissions is the setting to check when write tools don't appear in Claude's Microsoft 365 connector for a personal Microsoft account. Write tools are the ones that let Claude draft and send email, manage calendar events, and create or update OneDrive files. They're included with a personal account and stay on unless you turn them off, so confirm that each one is toggled on there. Personal accounts can be connected on Free, Pro, Max, and Ultra plans.